**Q: Our lockfile pins an older SDK, and autocomplete offers nothing for memory stores under `client.beta`. Did I misremember the feature?**

You remembered correctly. Claude Managed Agents has memory stores, which are workspace-scoped sets of small text documents that persist across sessions, and they are in public beta. In the Python SDK they live at `client.beta.memory_stores`. When an installed version lacks that namespace, the fix is to upgrade to the latest SDK release, so update the pin and reinstall.

After upgrading, the SDK sends the beta header `agent-memory-2026-07-22` automatically on all `client.beta.memory_stores.*` calls. Leave `managed-agents-2026-04-01` off those calls, because a memory store request that has both headers returns a 400.